**How can I tell which context management strategies a given Claude model works with?**

The Claude Models API reports this under `capabilities.context_management` in each model returned by `GET /v1/models`. A `supported` boolean gives the overall answer, and three entries cover individual strategies: `clear_thinking_20251015`, `clear_tool_uses_20250919` and `compact_20260112`. Any of those three may be null, so guard against that before reading its `supported` value. A model supporting all three returns:

```json
"context_management": {
  "clear_thinking_20251015": { "supported": true },
  "clear_tool_uses_20250919": { "supported": true },
  "compact_20260112": { "supported": true },
  "supported": true
}
```